**Reading new, changed and cleared plugin CLI policies**

A permission ceiling on a plugin CLI op takes one of three values: 'allow', 'ask' or 'blocked'. When an admin changes it, the Claude Compliance API feed (`GET /v1/compliance/activities`) reports the old and the new value together. An op that had no policy before shows null in `previous_max_permission`, while a cleared policy shows null in `max_permission`. Both fields belong to `cli_plugin_exec_policy_updated`. This excerpt shows a first policy being set on an op:

```json
{
  "type": "cli_plugin_exec_policy_updated",
  "previous_max_permission": null,
  "max_permission": "ask"
}
```